**Advice column: "I chose `us-east5` out of habit"**

*Our Python app builds its `AnthropicVertex` client for Claude Models on Google Cloud (Google managed) with `"us-east5"`, because that was the first region I thought of. We run Claude Sonnet 4.6 and want Claude Sonnet 5.6. Should the region stay?*

It can't stay for that upgrade. A named region means a regional endpoint, and those serve only Claude Sonnet 4.6 and earlier models. Anything newer has to go through the global endpoint (`"global"`) or a multi-region endpoint (`"us"` or `"eu"`).

Decide by what you need. Global is for maximum availability when data residency is flexible. Multi-region is for keeping data within a broad geography while getting higher availability than one region provides. Regional is for single-region residency or strict compliance mandates. You mention no residency requirement, so global fits.

Your habit has a cost, too. On Claude 4.5 and later models, regional and multi-region endpoints are priced 10 percent above global; for regional, that reflects the infrastructure behind dedicated regional capacity. Pay-as-you-go traffic works whichever type you choose. If you want provisioned throughput, check the model's page in Google Cloud's documentation to learn which endpoint types offer it.

Should multi-region ever be the better fit, the region value is the only thing to change in the client setup:

```python
from anthropic import AnthropicVertex

project_id = "MY_PROJECT_ID"
region = "eu"  # multi-region; "us" is the other identifier

client = AnthropicVertex(project_id=project_id, region=region)
```

For now, set `region = "global"` and pass `claude-sonnet-5-6` as the model.